A participant in an Anthropic study, survey, or interview needs to read two documents side by side to get the full set of privacy terms. The first is the Anthropic Privacy Policy, which also supplies the definitions of capitalized terms that the second document leaves undefined. The second applies alongside the first on every matter that it addresses, and its name is the Supplemental Anthropic Interviewer Privacy Policy.